**Q: New to this. If I connect Taktile to Claude, what tools do I get for Case Management?**

Case Management is the part of Taktile where cases are kept, and the connector's tools for it start with `case_management__`. The Taktile listing in the Claude marketplace includes these:

```
case_management__create_case
case_management__get_case
case_management__add_case_comment
case_management__complete_case_task
case_management__create_queue
case_management__create_template
case_management__create_template_version
```

Going by their names, the first four deal with individual cases: creating one, getting one, adding a comment and completing a task. The remaining three create a queue, a template and a template version. The listing summarizes this area as looking up and updating cases in Case Management.